All users on the Anthropic Console had access to two of its new prompt tools as of July 9, 2024, Anthropic said when announcing them. One tool asks Claude to produce test inputs for a prompt; the other lines up the responses from two or more prompts next to each other. Anthropic referred to them as the test case generation and output comparison features.